The Canopy build plan, `prompts/canopy/BUILD_PLAN.md`, is a project specification for a JIRA-like project management application. It sits in Anthropic's riv2025-long-horizon-coding-agent-demo repository, which was built for the AWS re:Invent 2025 demo and is now archived. The plan requires the agent's `generated-app/` directory to be a monorepo using npm workspaces, with five workspaces tied to build phases: `shared` for the API contract (Phase 1, written first), `infrastructure` for the CDK stack (Phase 2a), `backend` for the Lambda handlers (Phase 2b), `frontend` for the React/Vite app (Phase 3) and `e2e` for end-to-end tests (Phase 4).